Personal keys and service account keys can authenticate to the legacy Usage and Cost API for Claude Console organizations, provided that they are scoped to the organization. Such a key has the permissions of its owner: the user for a personal key, and the service account for a service account key. A key scoped to a single workspace doesn't work with `/v1/organizations/usage_report/messages` or `/v1/organizations/cost_report`.